**How to Start Using the FiftyOne Plugin**

The FiftyOne plugin, listed in the Claude plugin marketplace, offers 13 specialized skills for working with the FiftyOne platform in natural language. The skills cover dataset management, model inference, prediction evaluation, duplicate finding, embedding visualization and custom plugin development.

**1. Install the plugin.** Natural-language requests come after installation.

**2. Have the server running.** The skills connect to the FiftyOne MCP Server (`fiftyone-mcp`). The plugin requires this server to be running for dataset operations.

**3. Decide where your data comes from.** The plugin's core data skills import datasets from two kinds of location: a local directory or Hugging Face Hub. COCO, YOLO, VOC and KITTI are supported, among others. The same skills also export datasets to popular formats.

**4. Ask for what you need.** The plugin's listing suggests example prompts, matched here to goals:

| Goal | Example prompt |
|---|---|
| Clear out repeated images | "Find and remove duplicate images in my dataset" |
| Detect objects | "Run object detection on my dataset using a Zoo model" |
| Check predictions | "Evaluate my model predictions against ground truth" |
| Prepare training data | "Curate my dataset for training" |
| Visualize embeddings | "Create an embeddings visualization of my dataset" |
| Begin a custom plugin | "Scaffold a new FiftyOne plugin" |

These prompts are offered as ones to try. The listing's general instruction is to ask naturally for what you need once the plugin is installed.